**Q: I've built internal tooling for years, so I'm curious: what infrastructure stood between Sentry's root cause analysis and an automatically written pull request?**

Sentry needed to run a coding agent in order to turn a root cause analysis from Seer, its AI debugging agent, into a finished pull request. Running one meant building three things: sandboxing, lifecycle management and an agent runtime. Anthropic's case study on Sentry calls that a significant detour for a team focused on debugging. Claude Managed Agents, Anthropic's suite of APIs for building and deploying cloud-hosted agents, supplied the secure agent runtime, the sandboxing and the lifecycle management. By the case study's account, Sentry would otherwise have spent months building them.